**Choosing a Claude mobile app: a short decision guide**

Claude is available as a mobile app on two platforms, iOS and Android. The purpose of both apps is to let a person take Claude along on a mobile device. The choice between them depends on which operating system the device runs.

- **The device runs iOS.** Claude for iOS is the app for this platform.
- **The device runs Android.** Claude for Android is the app for this platform.
- **A group has a mix of devices.** Nobody has to change platforms to get a Claude mobile app, because one exists for each of the two systems. The iOS users take Claude for iOS and the Android users take Claude for Android.

Help for the apps follows the same split. The Claude Help Center has a collection named Claude Mobile apps, which is divided into three groups of articles: General, Claude for iOS, and Claude for Android. Someone with a question about the app on a particular device should start with the group named for that device's platform, and can also check the General group.